**True or false: Idira SWA and Workload Identity Federation**

Idira Secure Workload Access (SWA) issues workloads a JWT-SVID, a short-lived token carrying a SPIFFE ID. Workload Identity Federation exchanges it for a Claude API access token, based on a federation issuer and a rule whose `subject_prefix` matches the ID. Judge each statement before reading the answer.

**1. A reply from Claude proves that the exchange happened.**
False. If the Claude Console's Authentication events tab shows no exchange, the SDK authenticated with a different credential. Unset `ANTHROPIC_API_KEY` and `ANTHROPIC_AUTH_TOKEN`, then repeat the call.

**2. `.../sa/my-service-account*` and `.../sa/my-service-account/*` admit the same workloads.**
False. A trailing `*` grants access to every workload whose ID begins with the prefix, so the first form also matches `my-service-account-2`. For an ID that ends in a pod or container name, write `spiffe://prod.example.com/k8s-nodegroup/ns/my-namespace/sa/my-service-account/*`.

**3. A rule can still check the part of an ID that follows a pod name.**
True. When the pod or container name comes earlier in the ID, the `*` goes at that spot and a `condition` checks the rest. The prefix alone would admit anything that starts with it.

**4. `discovery` mode works for an issuer that Anthropic can't reach.**
False. That mode needs a public issuer. Use another JWKS source mode to give Anthropic the public keys.

**5. An organization with three SWA trust domains registers three federation issuers.**
True. Issuer URL and signing keys belong to each trust domain separately, so each domain has its own federation issuer.